A wine merchant's tasting-note generator always attaches Claude's unfinished answer when it resends a refused request to a backup model. Three different 400 errors show up. All of them come from fallback credit, the Claude API beta (header `fallback-credit-2026-07-01`) whose token credits what the refusing model read from its cache, and all share a fix: resend the original request without the appended assistant message.

- The request set `output_config.format`, and the error says the appended-assistant retry form is not available "for requests with output_format set".
- The request's `tool_choice` was `any` or `tool`, and the error names "a forced tool_choice".
- The error says the body "does not match the original refused request" because the partial response doesn't match or isn't accepted. The token still goes with the resend.

If server tools ran in either of the first two cases, both forms are rejected and the token must be discarded.